`build-report-lite.mjs`, the lite eval report builder that is always extracted with the claude-api skill, displays no artifacts. Input PDFs, screenshots and generated HTML do not appear in its `report.html`. It links each case's trace file, and the user opens the paths in the attachments' `ref` fields directly. Because people follow those paths by hand, a runner keeps every `ref` relative to the flow root (`.claude/hillclimb/<flow>/`), whether the lite builder or the full `build-report.mjs` makes the report.